`search_projects`, `search_folders` and `list_credentials` are tools in the n8n plugin for Claude, which lets users talk to their n8n instance directly from Claude. The two search tools look through projects and folders respectively, and the third lists credentials. All three are named in the plugin's Claude marketplace listing.

```
search_projects
search_folders
list_credentials
```